`/phone/monitoring_groups/{monitoringGroupId}` addresses a single monitoring group in the Zoom Phone API, with `{monitoringGroupId}` standing for that group's ID. The Zoom plugin's Phone reference in Anthropic's knowledge-work-plugins repository lists three methods on it. GET fetches the group by ID as `getMonitoringGroupById`, PATCH updates the group as `updateMonitoringGroup`, and DELETE deletes the group as `deleteMonitoringGroup`.

```
GET    /phone/monitoring_groups/{monitoringGroupId}
PATCH  /phone/monitoring_groups/{monitoringGroupId}
DELETE /phone/monitoring_groups/{monitoringGroupId}
```